A meetup host has her server running and does not want to read a long address aloud to everyone who joins. In Agent Battle, the Claude Managed Agents workshop where agents drive Minecraft bots, she puts the event settings in the code that everyone clones. She edits `.env.event` in the public `cwc-workshops/agent-battle` repo:

```bash
EVENT_URL='https://agent-battle-tokyo.fly.dev'
LEADERBOARD_KEY='devkey'
MC_SEED='611578087908456433'        # any number; same for everyone
```

`EVENT_URL` is the address of her deployed event server, and `MC_SEED` can be any number as long as it is the same for everyone. She then commits and pushes. Participants who clone the repo get these values automatically. Each of them exports only three things: their own `ANTHROPIC_API_KEY`, a `PARTICIPANT` name and `MINECRAFT_EULA=accept`.